**Setting an output style in the Claude Code Desktop app**

The `outputStyle` field in a settings file is how you set an output style (Claude's role, tone, and response format for a session) when using Claude Code in the Desktop app. One suitable file is `.claude/settings.local.json`, the same file that the terminal menu writes:

```json
{
  "outputStyle": "Explanatory"
}
```

Running `/config` in the Desktop app opens **Settings > Code** or **Settings > Claude Code** rather than a menu, so it behaves differently from `/config` in the terminal.